Anyone building automatic updates from the IP address file at https://claude.com/.well-known/sail needs to understand how the file is formatted and what to consider when using it. The file lists the addresses of Anthropic-hosted agentic browsers under Claude-Agent. Its format has not yet become a standard and may change as time passes. The technical description is found in draft-kelley-webbotauth-sail-00.